**Which price tier explains $0.063, $0.052, and $0.005?**

Three prompt-side costs were recorded for single Claude Haiku 5.5 requests in October 2026, when Anthropic tested changes to a cached conversation of about 101,000 tokens on the Messages API. Editing the system prompt came to $0.063 USD and changing top-level effort to $0.052 USD, whereas simply reading the cache came to $0.005 USD. All of these requests were over 100,000 prompt tokens, so the list rates applied were the model's long context prices.